# Can the transcript answer this? A guide for analysts

Remote session transcripts from the Compliance API (Claude Enterprise) hold user prompts, assistant responses, and tool calls and results. Before promising an answer from one, compare the question with these cases.

**"What was posted in this Slack channel on Tuesday?"**
Not reliably. A Claude Tag transcript reflects what reached Claude, and some Slack posts never do. An organization that needs every post has to keep its Slack history.

**"How did this message get into the Claude Tag session when nobody was talking to Claude?"**
Usually. Messages from other Claude sessions and Slack posts by other bots can arrive outside a person's turn. Most are returned as `user` messages with a `delivery` object giving the way they arrived and, where it was recorded, the sender.

**"What exact text did Claude receive in this turn?"**
Only in part. In any remote session, Anthropic's servers can add text for Claude to a `user` message. Some of it is left out of the transcript, and what stays is not always marked as added.

**"Why does the first message contain no request?"**
Often explainable in Claude Tag and the new projects experience. A `<session-context nonce="...">` block, which carries the session's instructions and context, usually opens the first `user` message and can be all of it. The block ends at a closing tag that repeats the `nonce` attribute.

**"What did Claude say on the voice call?"**
No, for Claude Duet. These sessions are in beta on the remote session endpoints under `product_surface` `claude_duet`, and Claude's side of voice calls is omitted. Other omissions include memory, internal tools, many other tools' inputs and results, helpline and election information banners, and Claude's earlier turns when the session was moved from another product.